Deleting an organization-owned Plugin's installation setting, whether the organization-wide one or an RBAC Group's, is an administrative write in a Claude Enterprise organization. The credential for it is an Admin API key, and that key must carry the scope `write:plugins`. A script that clears these settings through Anthropic's Plugins API therefore authenticates with such a key when it calls the Remove Plugin Installation Setting endpoint.